An administrator who wants an existing workload identity federation rule to apply to a particular workspace has to enable the rule for that workspace. In the Claude API, this is done by sending a POST request, authorized with an `org:admin` OAuth access token, to the rule's `workspaces` path. The operation is named Add Federation Rule Workspace, and its full route is `POST /v1/organizations/federation_rules/{federation_rule_id}/workspaces`.